`CLAUDE_CODE_ATTRIBUTION_HEADER=0` removes the attribution block from Claude Code sessions behind a Claude apps gateway. Claude Code 2.1.299 (October 14, 2026) added a field to that block in such sessions. The same release added support for turning the block off in Claude Desktop's Code tab, where the variable goes in the `env` of the Claude apps gateway's `code` policy.